The "Common Issues & Troubleshooting Checklist" for the Windows Meeting SDK, part of the partner-built Zoom plugin in the GitHub repository anthropics/knowledge-work-plugins, includes a short list headed "Still Having Issues?". That list gives five fallback steps for problems that remain unresolved. In order, the developer should check the SDK logs, enable debug output, verify the SDK version, review a working example, and check the Zoom Developer Forums. For the working example, the checklist refers to the complete code in its Authentication Pattern document.